An agent that only looks through files might need three built-in tools out of eight: `read`, `glob` and `grep`. Claude Managed Agents (beta) lets you name just those, each in a `configs` entry marked `"enabled": true`, while the remaining tools stay off. The off-by-default baseline comes from setting `enabled` to `false` in the `default_config` object of the `agent_toolset_20260401` entry.

```json
{
  "type": "agent_toolset_20260401",
  "default_config": { "enabled": false },
  "configs": [
    { "name": "read", "enabled": true },
    { "name": "glob", "enabled": true },
    { "name": "grep", "enabled": true }
  ]
}
```